**I've run client reviews for years, and the prep is always a hunt through several systems. Where does Claude for Financial Advisors get its information when it preps a review?**

Claude for Financial Advisors prepares a client review by pulling from four of the firm's sources: the CRM (customer relationship management system), the custodian, portfolio reporting and meeting notes. The Anthropic product works by connecting Claude to tools the advisory firm already runs on, and meeting prep is one of its ready-made workflows. Anthropic's on-demand webinar "Inside Claude for Financial Advisors" covers how this review prep works, along with which of a firm's tools connect today.